Content Studio is a plugin from TechWolf that appears on the Claude plugin marketplace at claude.com/marketplace/plugins/content-studio. Its marketplace listing describes it as a "Content studio for managing thought leadership content with a visual editor, Claude Code skills, and utility scripts." The skills it includes cover brainstorming, writing and performance review for LinkedIn posts, blog posts and opinion pieces.